# Four Levels of Error Handling in the Claude API Python SDK

The SDKs for the Claude API let an application choose how precisely it reacts to a failure. The most specific target is a single error code, a named reason found in `error.details.error_code`. One step wider is an HTTP status, such as 429. A third kind covers calls that got no response at all, and the widest covers every remaining error response. The patterns shown here need the latest version of the SDK.

In Python, each level is an `except` branch, and the branches run from narrow to broad:

```python
client = anthropic.Anthropic()

try:
    client.messages.create(
        model="claude-opus-5-6",
        max_tokens=1024,
        messages=[{"role": "user", "content": "Hello, Claude"}],
    )
except anthropic.EnforcedSpendLimitReachedError as e:
    print("Monthly spend cap reached:", e.api_message)
except anthropic.RateLimitError as e:
    print("Rate limited. Request ID:", e.request_id)
except anthropic.APIConnectionError:
    print("Connection failed")
except anthropic.APIStatusError as e:
    print(e.status_code, e.type)
```

The first branch matches only the code `enforced_spend_limit_reached`, which signals the monthly spend cap. The second takes any other 429. The third, `anthropic.APIConnectionError`, stands for errors that come without a response; a network failure and a timeout are typical cases. The last, `anthropic.APIStatusError`, receives whatever error response the earlier branches passed over.

Timing matters when reading these branches. The SDK may retry a request on its own, and an exception surfaces in application code only once those retries, if there were any, have failed. A message such as "Rate limited" in the example is therefore printed after the SDK has finished any retrying it was going to do for that call.